**Where the MCP Inspector backend listens**

By default, the web backend of MCP Inspector v2 listens on `127.0.0.1`. You may point it at one particular address without any extra setting, since naming a single address is one intentional exposure. Asking for all interfaces is treated differently: `0.0.0.0`, `::` and equivalent spellings are rejected until you set `DANGEROUSLY_BIND_ALL_INTERFACES=true`.